**Session thread agent of `type: "agent"`**

`BetaManagedAgentsSessionThreadAgent` is the shape that a Managed Agents session thread's `agent` field takes when its `type` is `"agent"` (Claude API, beta). It is a snapshot from thread creation time and carries `id`, `version`, `name`, `description`, `model`, `system`, `tools`, `skills`, `mcp_servers` and `execution_identity`. The multiagent roster is not repeated in this object. Read the roster from `Session.agent`.